WKWebView download behavior comes with a version condition in Zoom Virtual Agent iOS integrations: it requires iOS 14.5+ support paths. The Zoom plugin's virtual-agent iOS troubleshooting guide states this requirement under the heading "File Download Inconsistency", one of the common issues that it lists. The guide belongs to the partner-built Zoom plugin for Claude, which is published in Anthropic's knowledge-work-plugins repository on GitHub.